**Okay, I keep mixing up `/zra/team` and `/zra/teams` in Zoom Revenue Accelerator. Which one lists all the teams on the account, and when do I use the other?**

The plural path does the listing: `GET /zra/teams`, operation ID `ListTeams`, lists account teams. An older version, `GET /iq/teams` (`ListAccountTeamsDeprecated`), is marked Deprecated, and it is the only deprecated operation among the 18 in the Teams tag.

Every other team operation uses the singular `/zra/team` path. That covers creating, updating, moving and deleting teams, along with managers, members and additional access. So of the 18 Teams operations in the Zoom plugin's Revenue Accelerator reference (anthropics/knowledge-work-plugins), two have plural paths and both list account teams.